After adding a Model Context Protocol (MCP) server to Claude Desktop, you may want to check that server's status while debugging the integration. Start in the chat input, the area where messages are typed, and click its plus icon. Then find the server by looking under **Connectors** or under **Plugins**.